**Some of our `parse()` calls pass `stream=False` and a few pass `stream=True`. Same fix for both when upgrading the `anthropic` Python SDK to 1.x?**

No, the two cases differ. Version 1.x removed the `stream` argument from `messages.parse()` and from `beta.messages.parse()`, so both kinds of call need an edit.

For `parse(..., stream=False)`, delete the argument and leave the rest of the call as it is.

For `parse(..., stream=True)`, be aware that the flag never streamed anything, even on 0.x. Move these calls to the `messages.stream()` helper, which supports the same structured-output types, such as a Pydantic class named `Order`:

```python
with client.messages.stream(..., output_format=Order) as stream:
    message = stream.get_final_message()
if message.stop_reason != "end_turn":
    raise RuntimeError(f"No structured output: {message.stop_reason}")
order = message.parsed_output
```